A long build log stops mid-line in a Claude Code transcript that a developer at a firmware shop has just retrieved, and the compiler error the developer needs sits past the cutoff. The first suspicion is a parsing bug.

The cause is a default limit in Compliance API session transcripts for Claude Enterprise. It applies equally to local sessions (on users' machines) and remote sessions (in the cloud). Each `tool_use` input, which is what Claude passed to a tool, is truncated to 10,000 bytes. So is each `text` entry in a `tool_result`, which holds what the tool returned.

The limit can be raised on request, up to about 1 MiB for each input or entry. The developer should retrieve the transcript again with a higher limit, knowing that anything beyond roughly 1 MiB stays cut off.